**Q: What does the file layout of a small hand-written Claude Code mod look like?**

The tutorial mod `first-mod` uses three files. It counts the tool calls Claude makes, shows the count beside the spinner while Claude works, and adds a `/tally` command that prints it.

```text
first-mod/
├── .claude-plugin/
│   └── plugin.json
└── hooks/
    ├── hooks.json
    └── register.js
```

`.claude-plugin/plugin.json` is the plugin's manifest. `hooks/hooks.json` points to the code file. `hooks/register.js` is that code, known as the hooks module, whose functions Claude Code calls when events happen. Use Claude Code v2.1.287 or later.